Someone on an individual Claude plan (Free, Pro, Max, or Ultra) can switch on example skills, upload their own skills from the skills list, and turn each skill on or off. All of this depends on one capability being active first. To check it, open Settings > Capabilities and look for Code execution and file creation. If the updated Settings layout is showing, the same option carries the label Create and edit files.